**No git repo, and my `WorktreeCreate` hook failed. Is the Claude Code background session stuck?**

It isn't stuck. By default, `worktree.bgIsolation` is `"worktree"`, which has Claude Code block `Edit` and `Write` under a background session's current directory until the session calls the `EnterWorktree` tool. Outside a git repository, a failing `WorktreeCreate` hook releases that block, and the session can edit the working directory in place.

Keep two things in mind. The release is tied to being outside a git repository, as you are. It also means the session's edits can land in your actual working directory after the hook fails, not in an isolated copy.